Linh sells second-hand furniture in Vietnam and already spends her working day in Claude Code. She wants to stop switching to a browser each time she needs to look something up on the marketplace where she trades, reply to a buyer or tend to her shop.

Eno.vn, a plugin listed in the Claude plugin marketplace, covers those three jobs. It is built for eno.vn, a marketplace in Vietnam, and lets a user search that marketplace, answer chats and offers, and run an eno.vn shop from Claude Code. Linh's searching, her correspondence with buyers and her shop upkeep all fall within that description. To get it, she opens the Eno.vn listing in the Claude plugin marketplace and selects "Add to Claude", which opens in a new tab.